**`client.beta.skills` without the beta header**

`client.beta.skills` changed in the Claude SDK versions of August 27, 2026: Python 1.2.0, TypeScript 0.122.0, Go 1.68.0, Java 2.59.0, Ruby 1.67.0, and C# 12.44.0. It dropped the `skills-2025-10-02` header and returned the same shapes as `client.skills`. With that change, `client.beta.skills.delete()` removed a Skill along with every one of its versions. Requests that still include the header keep receiving the beta shapes.